Long-term keys are the second type of Amazon Bedrock API key (bearer token) for Claude in Amazon Bedrock on the `bedrock-mantle` endpoint. Each one belongs to an IAM user and has that user's permissions. It remains valid until its expiration date, and a key without an expiration date never expires. AWS recommends this type only for exploration. The short-term type differs on lifetime, lasting 12 hours at most.